The number 256 is the one explicit schema complexity cap for Claude structured outputs, with the caveat that Claude 5.5 and earlier models differ in some rules and limits. It is counted per request. What it counts is tools that use strict tool use, which are the tools defined with `strict: true`. Staying under that count does not exempt a request from internal limits on compiled size.